An insurance broker keeps its workloads on AWS and its staff identities in Microsoft 365. Tomás, the cloud administrator, has been asked to bring Claude into Word, and he wants no extra server sitting between the add-in and AWS.

The Bedrock direct connection path for Claude's Office add-ins (Claude for M365) does this. The add-in authenticates via Microsoft Entra ID and calls Amazon Bedrock directly, without intermediaries. Tomás has to prepare two things on the AWS side. The first is an AWS account with Claude model access enabled in the target region. The second is an IAM OIDC identity provider and a role, configured to trust Microsoft Entra ID tokens. He should check the region before he begins, because Bedrock direct does not support AWS GovCloud (US) regions.